**Q: A colleague keeps saying "maintenance capex" and "growth capex" when we talk about the dcf-model skill. What's the difference, and how big is each supposed to be?**

A: They are two purposes for capital expenditure (CapEx) that the dcf-model skill separates. In this skill, which belongs to the model-builder plugin in Anthropic's financial-services repository and builds discounted cash flow valuations, maintenance CapEx is the spending that sustains current operations, at about 2-3% of revenue. Growth CapEx supports expansion and adds another 2-5% of revenue on top of the maintenance amount. The skill also says that total CapEx should align with the company's growth strategy.